A production planner runs Infor M3 and has it connected, yet the setup conversation still asks him for a file of operation sequences. A friend at a NetSuite plant was never asked. He wonders if something is broken.

Nothing is. In the `onboarding` skill of the Claude for Manufacturing plugin, the "Part master / routing export" line of the document intake list is skipped entirely when NetSuite is live. With Infor M3 live, only the part master is skipped. M3 gives this plugin no routings, so the routing export is still asked for, and he should supply it if he has one.

A similar rule covers maintenance history. That line is skipped when a connector to the plant's CMMS, its maintenance management system, is live, a status shown as `live (custom)`.